Troubleshooting an unreachable GitHub repository in Claude Tag follows a fixed order: the organization link, then the channel grant, then the access level. Confirm **Connected** for the owning GitHub organization at claude.ai/admin-settings/source-control, look for the repository in the channel page's **Claude's access** table, and, when a push, pull request, or comment was refused, see whether that table marks it **Read-only**. Use this sequence when Claude reports that GitHub returned a 403 or answers "That environment or repo isn't configured for Claude Code".